"We'll pick something now and change it after launch," says the project lead of a hotel-review summarizer, looking at the field that decides where a new Claude Platform workspace keeps its data.

That field is workspace geo. It controls where data is stored at rest and where endpoint processing, such as image transcoding and code execution, takes place. Changing it after launch is not possible: the value is set when the workspace is created and stays fixed. The decision is simple for now, since `"us"` is currently the only workspace geo available.

What the team can adjust later is inference geo, a separate setting for where model inference runs. On Claude 4.6 and later models, each Messages API request can pass `inference_geo` as `"us"` or `"global"`, and on the Claude API the workspace's default can be edited.